Priya leads product work at a small software company and has a list of jobs her team hands to Claude. Some come up once, while others follow the same steps week after week. She wants to know which are worth writing up as reusable instructions.

The test in Anthropic's "Complete Guide to Building Skills for Claude" is repeatability. A skill is a folder of instructions that teaches Claude a specific task or workflow, and the guide says skills are powerful when you have repeatable workflows. It gives four examples: generating frontend designs from specs, conducting research with consistent methodology, creating documents that follow a team's style guide, and orchestrating multi-step processes. Priya can compare her list against those four. Her designers' recurring spec-to-interface work matches the first example, and the reports that must follow the team's style guide match the third.